**Q: We don't stream. The first model apparently wrote a few paragraphs, then declined, and server-side fallback switched models. I never saw those paragraphs, so they're free, right?**

No, they're billed. Under server-side fallback (beta, header `server-side-fallback-2026-07-01`), where the Claude API retries a refused request on another model, an attempt that declines partway through its output is charged. That includes the output that a non-streaming response leaves out, so not seeing the text doesn't remove the cost. The attempt that actually answered the request is billed as well. In your case you pay for two attempts: the partial one and the final one, each at the prices of the model that ran it.